# Shell behavior in Claude Code 2.1.327

Claude Code is Anthropic's coding tool that works from the terminal, and it runs shell commands through a Bash tool and a PowerShell tool. Release 2.1.327 shortened several waits around these shells, and some of the gains came with a change in behavior.

## The first Bash command

A session's first Bash command became faster because the shell's start-up files may now run before the command is approved. They may run even if the command is then refused. Anyone who does not want this can turn it off by setting an environment variable:

```bash
CLAUDE_CODE_DISABLE_SHELL_HEAD_START=1
```

## Finding PowerShell on Windows

On a Windows machine with no Git Bash and no `pwsh` on PATH, Claude Code now checks PowerShell's standard install locations at once, which improves start-up time. The order of preference changed along with it: the `powershell.exe` in System32 now wins over a copy that appears earlier on PATH. Separately, the PowerShell tool on Windows became faster by up to about half a second per command.

## Commits made from the shell

The release also improved commits on newer models and in PowerShell. There, Claude is now told not to commit files that likely contain secrets. The change takes the form of an instruction given to Claude.